**Simple, reliable splitting with rough edges**

Developers who want an easily implemented splitter that works reliably on different document types can cut text into pieces holding roughly the same number of characters or words. The price is that cuts land mid-sentence, breaking words, and a piece can end up separated from the header that identifies its topic. This method is size-based chunking, the most straightforward way to prepare documents for Retrieval Augmented Generation (RAG) with Claude on Google Cloud's Vertex AI.